**What triggers `resumption_token_required` on a tokenless request**

`resumption_token_required` is returned by Resumable Messages (Claude Platform, beta) as a 400 `invalid_request_error`. One trigger is a request without a resumption token whose `messages` ends in any of these:

- a server tool call
- a server tool result
- an incomplete `thinking` block

Another is a continue request from a paused response on a message thread that has no token and empty `messages`. Send the token, or continue without a token if you have none.